**The report field**

`report` is the part of `project.json` that frames the final report in Anthropic's Clinical Trial Forecast skill. It holds `goal`, `decision`, `audience`, `scope_note`, `flip_criteria` and `sections`. The `flip_criteria` entry says what evidence would change the forecast materially. For `decision`, Claude uses the person's decision if stated, and otherwise what an investor or sponsor would decide on the forecast. The `audience` is "drug-development decision makers and clinical-development specialists" unless the request names another.